`params.request_state` tells a Python MCP server (`mcp` 2.3.0) which half of a Claude file upload it is handling. `None` marks the first call, while a value sends the call to your `second_call` function. The first call returns an `input_required` result with upload targets under the experimental files extension. If the file in that first call includes `data`, refuse it with a `complete` result that has `isError: True`.

```python
FILES = "io.modelcontextprotocol/files"

target = {
    "fileId": file["id"],
    "url": url,
    "headers": {"Content-Type": file["mimeType"]},
    "credentials": "omit",
}
return {
    "resultType": "input_required",
    "requestState": request_state,
    "_meta": {FILES: {"uploads": [target]}},
}
```